**Q: My understanding is that in claude-for-manufacturing a supplier we haven't confirmed as approved still shows up in the bid comparison. Is that correct?**

Yes. Under the plugin's supplier-bid contract, a bid marked `approval_status: not_confirmed_approved` is shown in the `supplier-quote-request` comparison. There is a condition attached: any recommendation of that bid must name the requalification the supplier needs first. The status field takes one of three values, `approved`, `approved_single_source` or `not_confirmed_approved`, drawn from the candidate list in step 8 of the skill, and the contract says a good bid never upgrades it. So a low price from an unconfirmed supplier stays visible, with its status unchanged.